**Plugin versions in the beta organization Plugins API**

On the Claude platform, the beta organization Plugins API handles the versions of a Plugin through four endpoints: Create Plugin Version, List Plugin Versions, Get Plugin Version and Download Plugin Version Archive. All four sit under one path, in which `{plugin_id}` stands for the Plugin in question:

```
/v1/organizations/plugins/{plugin_id}/versions
```

Two of the four use this path with nothing added, and the HTTP method tells them apart. A `POST` request is Create Plugin Version. It takes an upload of the new version's files and adds that version to an organization-owned Plugin. A `GET` request to the same path is List Plugin Versions, which returns the Plugin's versions with the newest one first.

Creating a version can also change what members receive. The served version is the version of a Plugin that is served to members. An uploaded version takes over that role, with one exception: when the Plugin's served version has been pinned, the upload adds a version without becoming the one served. The newest version and the served version can therefore differ for a pinned Plugin.

Extending the path by one segment narrows a request from the whole collection to a single version:

```
GET /v1/organizations/plugins/{plugin_id}/versions/{version}
```

This is Get Plugin Version. It retrieves one version of the Plugin, either a version identified by its ID or the Plugin's newest version. The fourth endpoint, Download Plugin Version Archive, completes the set.